"Company 101" is a group of seven required charts in Task 4 (Chart Generation) of the initiating-coverage skill, which ships in the equity-research plugin of Anthropic's financial-services repository. The seven are chart_05 Company Overview/Timeline, chart_06 Key Milestones Timeline, chart_07 Organizational Structure, chart_08 Product Portfolio Overview, chart_09 Customer Segmentation, chart_15 Market Size Evolution (TAM) and chart_16 Competitive Positioning Matrix.